**Troubleshooting: a Claude API invoice is still past due after a bank transfer**

**Symptom.** Your organization paid a Claude API invoice from Anthropic by bank transfer, yet the invoice is still listed as past due.

**Possible cause 1: the payment was short.** A bank transfer has to match the invoice amount exactly. If it falls short by even a few cents, the payment isn't applied, and the invoice remains past due until the remaining amount arrives.

*Check:* compare the transfer with the "Amount due" line. That line equals the invoice total minus any applied balance, and it is what an organization paying by bank transfer owes. An "Applied balance" line means that an existing account balance was automatically put toward the invoice, and a negative value there is credit being used. Because "Amount due" already reflects that credit, subtracting it a second time leaves the transfer short.

*Fix:* send the remaining amount. For instance, if $500.00 is due and $499.95 arrived, the missing $0.05 has to arrive before the invoice can clear.

**Possible cause 2: the payment is still processing.** When the full amount has been received, the invoice is marked paid automatically. Processing can take around five business days, so a correct transfer may leave the invoice looking unpaid during that period.

*Check:* count the business days since the full amount was received, including any follow-up transfer that covered a shortfall.

*Fix:* allow the processing time to pass and then look at the invoice status again.